**Can Claude tell me how a HubSpot campaign did? We ran emails, a landing page and a couple of blog posts.**

Yes, through the HubSpot integration in the Claude marketplace. Its listing says it can analyze campaign performance across emails, landing pages and blog posts, which are the three channels you used. Campaign attribution is also one of the uses the listing names for the integration. Among the tools it provides is `get_marketing_email_analytics`, alongside `manage_marketing_email` and `manage_landing_page`. Campaigns are also among the HubSpot records the integration can search and update from within Claude.